Priya has inherited a half-finished meeting tool, and its logs are full of bare integers: some label messages, some label things that happened in a call, and some label failures. She wants one place that turns those numbers into names.

The partner-built Zoom plugin for Claude, in Anthropic's knowledge-work-plugins GitHub repository, has an RTMS skill with a data-types reference at `partner-built/zoom-plugin/skills/rtms/references/data-types.md`. The file describes itself as a "Complete reference for all RTMS enums and constants." An enum is a table that pairs numbers with names. Among its tables are RTMS_MESSAGE_TYPE for messages between client and server, RTMS_EVENT_TYPE for events such as a participant joining, RTMS_ZCC_VOICE_EVENT_TYPE for Zoom Contact Center voice events, and RTMS_STATUS_CODE for success and error codes. Because one number means different things in different tables, Priya first works out which enum each logged value belongs to.